Did the crash a user reported actually occur, and does it keep coming back? An admin supporting Claude for M365 can answer both questions from a day-by-day timeline of app crashes and hangs that Windows maintains. If someone says Excel froze during a Claude request, the admin looks at that day and at other days to judge the frequency. The Windows-only tool with this timeline is Reliability Monitor.